**How much warning comes before a Claude model is retired?**

*Planning our release calendar. What's the minimum lead time before a Claude model we depend on stops answering, and how would we hear about it?*

For publicly released models, Anthropic gives at least 60 days' notice before retirement, the point at which a model becomes unavailable and requests to it fail.

The news arrives through two channels. Anthropic announces the retirement on its model deprecations page, and it emails customers who have active deployments of that model on the Claude API. As an illustration, developers using Claude Opus 4.5 were notified on November 23, 2026, of a January 22, 2027 retirement on the Claude API. If you reach Claude through a cloud platform, check which retirement dates apply there instead of counting on an email.